**When is a bad image answer worth reporting?**

*Claude Sonnet 5.5 keeps misreading a wiring diagram. Straight to support, or is there homework first?*

Homework first; there are three steps in order.

1. Check the input. The diagram should be clear, high-quality, and correctly oriented.
2. Work on the request. Try prompt engineering techniques to improve the result.
3. Escalate if the misreading persists. In claude.ai, flag the output with the thumbs up/down control, or contact the support team at https://support.claude.com/.

For step one, look at the file your code really sends to the Claude API. Heavy compression, or resizing of an oversized image, can make a diagram's text harder to read.